### `messageBreakdown` (TypeScript Agent SDK)

`messageBreakdown` is an optional field of `SDKControlGetContextUsageResponse`, the type that `getContextUsage()` returns in the TypeScript Agent SDK. It contains seven token counts, from `toolCallTokens` to `unattributedTokens`, and two arrays: `toolCallsByType`, with separate call and result counts per name, and `attachmentsByType`, with one count per name.

```typescript
messageBreakdown?: {
  toolCallTokens: number;
  toolResultTokens: number;
  attachmentTokens: number;
  assistantMessageTokens: number;
  userMessageTokens: number;
  redirectedContextTokens: number;
  unattributedTokens: number;
  toolCallsByType: { name: string; callTokens: number; resultTokens: number }[];
  attachmentsByType: { name: string; tokens: number }[];
};
```